**Theme, fonts and color in a structured pptxgenjs deck**

The pptx skill in Anthropic's anthropics/skills repository tells Claude to build each new presentation with the `pptxgenjs` library as a *structured deck*, meaning one that rests on a theme, layouts, placeholders and sections. Its reasoning is that such a deck can be restyled in one place and edited in PowerPoint without fighting it. The exception is a user who asks for a quick throwaway.

Everything starts from a theme object whose colors are hex values:

```js
const THEME = { name, headFontFace, bodyFontFace,
  colors: { dk1, lt1, dk2, lt2, accent1 … accent6, hlink, folHlink } }
const C = pres.SchemeColor
```

The library's own `pres.theme` accepts the two fonts and nothing else. After that, no font is named: titles get the heading font and other text gets the body font. Chart text is the exception, since it is hard-coded Arial. Its `*FontFace` options take `"+mn-lt"` for the theme body font, and `"+mj-lt"` is the heading font.

Colors come from `C`. `C.text1` and `C.text2` map to `dk1` and `dk2`; `C.background1` and `C.background2` map to `lt1` and `lt2`. A few options accept only hex, read from `THEME`: `valGridLine.color`, `catGridLine.color`, `shadow.color`, and, on a one-series bar chart, `invertedColors` or more than one `chartColors`. A scheme color in one of them is written without complaint as `<a:srgbClr val="bg2"/>`. Being hex, these values will not follow a later change of theme.

pptxgenjs cannot write theme colors, so a final step does it:

```js
await pres.writeFile({ fileName: "deck.pptx" })
await applyTheme("deck.pptx", THEME)
```

Until `applyTheme` runs, scheme colors resolve to Office's stock palette. If it finds a scheme color in a hex-only option, it throws and changes nothing; the fix is to correct what it names and rebuild.